# Reference card: `stats` and `stop` across SDK, REST and CLI

Claude Managed Agents (beta) can run tools in a self-hosted environment (`config.type: "self_hosted"`), where a worker on your infrastructure long-polls Anthropic's work queue and claims work items. Two operations watch and control that queue, and each is reachable in three ways.

| Interface | Read queue statistics | Stop one work item |
|---|---|---|
| SDK, under `client.beta.environments.work.*` | `stats(environment_id)` | `stop(work_id, environment_id=)` |
| REST | `GET /v1/environments/{id}/work/stats` | `POST /v1/environments/{id}/work/{work_id}/stop` |
| `ant` CLI | `ant beta:environments:work stats` | `ant beta:environments:work stop` |

**What comes back.** The statistics object has `type` set to `"work_queue_stats"` and carries four more fields: `depth`, `pending`, `oldest_queued_at` and `workers_polling`. Stopping an item returns `work.state`.

**How the calls authenticate.** All six entries are control-plane calls, meaning that they manage the environment rather than execute tools in it. They take an API key in `x-api-key` together with the `managed-agents-2026-04-01` beta header. The environment key (`sk-ant-oat01-...`, held by workers as `ANTHROPIC_ENVIRONMENT_KEY`) is the wrong credential here, whichever interface sends the request.

**Where the calls run.** An API key is scoped to the organization, and the worker host is where the agent's tool calls execute. Scripts, HTTP clients and `ant` sessions that issue `stats` or `stop` therefore belong on another machine, out of reach of those tool calls.

**Which identifiers are needed.** Reading statistics takes only the environment ID. Stopping work takes the environment ID plus the ID of the work item, as the REST path with its two placeholders shows.